# Comparing `ZoomVideoSDKInitParams` and `ZoomVideoSDKSessionContext`

The Zoom Video SDK for Windows is configured through two structures, both documented in the API reference of the partner-built Zoom plugin in Anthropic's knowledge-work-plugins repository. `ZoomVideoSDKInitParams` is passed to `initialize`, which is called once. `ZoomVideoSDKSessionContext` is passed to `joinSession`.

| Aspect | `ZoomVideoSDKInitParams` | `ZoomVideoSDKSessionContext` |
|---|---|---|
| Fields marked required | `domain` | `sessionName`, `userName`, `token` |
| Media-related fields compared here | Raw data memory modes, indirect raw data | Pointers to custom media objects |

**Required values.** Initialization needs a `domain`, a `const zchar_t*` set to `L"https://zoom.us"`. Joining needs a session name, a user name and a JWT in `token`, while `sessionPassword` may be left out because it is optional.

**Logging.** The log settings belong to the initialization structure, where `enableLog` switches logging on and `logFilePrefix` gives the log file prefix.

**Raw data settings.** The initialization structure carries one `ZoomVideoSDKRawDataMemoryMode` field for each kind of media: `videoRawDataMemoryMode`, `shareRawDataMemoryMode` and `audioRawDataMemoryMode`. A boolean, `enableIndirectRawdata`, governs indirect raw data access. The `extendParams` field points to a `ZoomVideoSDKExtendParams` structure, which includes `speakerTestFilePath`.

**Custom media.** Objects that supply or process media are attached through the session context rather than at initialization. It has four pointers for them:

```cpp
IZoomVideoSDKVideoSource* externalVideoSource;
IZoomVideoSDKVirtualAudioMic* virtualAudioMic;
IZoomVideoSDKVirtualAudioSpeaker* virtualAudioSpeaker;
IZoomVideoSDKVideoSourcePreProcessor* preProcessor;
```

An application looking for a memory mode therefore checks `ZoomVideoSDKInitParams`, and one looking for a virtual microphone or an external video source checks `ZoomVideoSDKSessionContext`.